A general counsel is training a junior lawyer and wants to show what typically goes wrong when a product reaches into a new market or a new kind of user.

The Eight-Category Launch Review Framework in Anthropic's `product-legal` plugin (anthropics/claude-for-legal) gives three common findings under its regulatory / sector-specific category.

The first concerns sector: a product expands into a regulated sector without the supporting infrastructure that the regime requires, namely contracts, controls and disclosures. The second concerns audience: a feature could be used by a regulated audience, such as children, without the protections that the applicable regime requires. The third concerns geography: international expansion into a jurisdiction with localization, licensing or notice requirements.

These mirror the category's key question, "Does this touch a regulated sector, audience, or jurisdiction?" The framework calls for researching the applicable regimes before concluding that a given fact pattern is or isn't a problem.